**Q: I keep seeing "verification loop" in Claude Code discussions. As I understand it, the agent tests its own work and fixes the failures before continuing. Is that right?**

Yes. A verification loop is a repeating cycle in which an AI agent checks its own work, by running tests, linters or custom checks, and fixes what fails before moving on. Delba de Oliveira gave that definition in the July 22, 2026 article "Building verification loops in Claude Code with skills." In Claude Code, these loops can be packaged as skills. Every session then applies the same checks automatically, instead of relying on a human to remember them.